A tool use system prompt is inserted by the Claude API itself whenever a request uses `tools`; its job is to enable tool use for the model. The developer does not write it, yet it counts toward cost: its tokens are added to the normal input and output tokens to calculate the request's total. Its size depends on two things, the model and the `tool_choice` setting. With at least one tool provided, Claude Sonnet 5 uses 354 tokens under `auto` or `none` and 474 under `any` or `tool`.